For a complex task in Claude Code, you can settle the approach with Claude on your own machine and hand the execution to a cloud session. The cloud VM gets the plan by cloning it, so the plan file must be saved in the repo, committed, and pushed before you run something like `claude --cloud "Execute the migration plan in docs/migration-plan.md"`. The local half, where Claude explores by reading files and running commands and then proposes the plan, is plan mode:

```bash
claude --permission-mode plan
```